**Any gotchas with Agent Skills on Microsoft Foundry before I commit to it?**

Two limits apply. First, Agent Skills on Microsoft Foundry work only with deployments that are hosted on Anthropic, so confirm your deployment is that kind. Second, the skill version download endpoint is not supported on Foundry:

```
GET /v1/skills/{skill_id}/versions/{version}/content
```

Any tooling that relies on this endpoint to download a skill version can't be pointed at Foundry. For deployments hosted on Anthropic, the availability of Agent Skills, Claude's modular packages of instructions, metadata, and optional resources, is stable.